**`requiresUserInteraction` tools and mod approvals**

`requiresUserInteraction` marks an MCP tool as one that requires user interaction, the same category that `AskUserQuestion` belongs to in Claude Code. For tools in this category, an approval from an installed mod through the `tool.check` event doesn't skip the prompt, so you still see it. This behavior requires Claude Code v2.1.292 or later.